A contract developer moves between tools all day: a desktop chat app for planning, a terminal assistant for scripts and a code editor for client projects. She doesn't want to pick a memory tool that runs in only one of them.

According to its Claude marketplace listing, Perseus Vault works with any MCP host, that is, any application that can use MCP tools. The listing names Claude Desktop, Claude Code, Cursor, Hermes Agent and Perseus, and adds "and more," so those five are examples and the list is open. Perseus Vault delivers its persistent memory as 122 canonical MCP tools, which is why MCP support in the host is the thing for her to check in each application she uses.